**Connectors and exports compared in Claude for Manufacturing**

A plant's data can reach the Claude for Manufacturing plugin through a live connector or through exported files, and the `onboarding` skill examines the two routes differently.

| | Supported connector | Export folder |
|---|---|---|
| What it is | Microsoft 365, Oracle NetSuite, Infor M3 or Autodesk Fusion | A folder that receives the plant's existing scheduled exports on a predictable path and cadence |
| Interview group | 1, Systems | 3, Export folder and dropped files |
| What happens | Tested once named, for what is live and what it returns | Location asked, contents listed, each file identified |
| Also noted | No business data is pulled, since the test covers reachability and shape | Refresh cadence and coverage window are recorded per file |

The plugin treats the folder as its data foundation, in place of a connection to the plant's manufacturing execution system (MES).

Two of the connectors come with specific instructions. For NetSuite, which is heavily customised for each customer, Claude must report the record types and a sample of fields that actually came through. The warning against presuming a standard schema applies to the supported connectors generally. For Infor M3, the test call is `MNS150MI_GetUserData_CurrentUser`, and Claude repeats back the company, division, facility and warehouse in the response. Standard cost and quote history are not available to the plugin from M3, and the skill has Claude say so a single time during this step.

Whichever route applies, the system is written by name into the `### Systems` section of the profile with one of these values:

```
live (supported)
live (custom)
file
none
```